A hotel concierge bot sends the same property guide as its system prompt all day, but costs never drop. The developer is sure the prompt doesn't change. Its first line, though, is built with `datetime.now()` so the bot knows the time.

That timestamp defeats Claude API prompt caching. Caching is a prefix match: any byte change anywhere in the prefix invalidates everything after it. The symptom in the Python SDK is this value staying at zero across repeated requests that should share a prefix:

```python
print(response.usage.cache_read_input_tokens)
```

A persistent zero points to a silent invalidator, something that alters the prefix unnoticed. The usual suspects are `datetime.now()` or a UUID in the system prompt, unsorted `json.dumps()` output, and a tool set that varies from one request to the next. For the concierge, the fix is taking the timestamp out of the system prompt.